Publishing a Claude plugin submits it to the organization's library so that anyone in the organization can install it. It is available on Team and Enterprise plans for plugins that the member uploaded or created in Customize. Publishing differs from sharing in who holds control. A shared plugin goes to specific people or groups and stays under its creator's control. A published plugin is handed to the organization, which manages it from then on.